**Delete External Storage with curl (Claude API)**

Delete External Storage, a beta organization endpoint of the Claude API, is called with curl against `api.anthropic.com`. The shell variable `$EXTERNAL_STORAGE_ID` holds the ID of the storage, and `$ANTHROPIC_API_KEY` is sent as a bearer token in the `Authorization` header. The request also carries the `anthropic-version` and `anthropic-beta` headers.

```bash
curl https://api.anthropic.com/v1/organizations/external_storage/$EXTERNAL_STORAGE_ID \
    -X DELETE \
    -H 'anthropic-version: 2026-10-21' \
    -H 'anthropic-beta: efs-2026-10-01' \
    -H "Authorization: Bearer $ANTHROPIC_API_KEY"
```